**When an Inference hooks request has a value I've never seen, say a new client or reason, what should my code fall back to?**

Inference hooks, limited to Claude Enterprise organizations, define a fallback for four cases your AI security server may meet in a frame, the request Anthropic sends for a verdict:

| What you receive | Treat it as |
| --- | --- |
| A new `source.client` value | `null` |
| A `reason` value you don't recognize | `null` |
| A `sensitivity_labels` object with an unrecognized `type` | `not_checked` |
| A `content` object with an unrecognized `type` | `not_sent` |

Substitute the fallback while parsing, then run your usual rules and return an allow or deny verdict. These values show up as the protocol grows, and an unrecognized type or field is never grounds for rejecting the request.